**Long-time API user, first week on Claude Managed Agents. I take it `sessions.create` is the call that makes the agent go?**

Not in its basic form. A session in Claude Managed Agents (beta) is an agent instance within an environment, and its lifecycle has two steps. This Python call covers only the first one:

```python
session = client.beta.sessions.create(
    agent=agent.id,
    environment_id=environment.id,
)
```

After it returns, the session exists, but the agent has been given nothing to do. Step two is to send a user event to that session, and work begins then. The exception is a create call with a non-empty `initial_events` list, which collapses both steps into one request. If you run on Amazon Bedrock, expect to adapt the sample, since most session samples need changes there.